**How do I know the customer was the one charged?**

The API reply won't tell you. A Linked billing request (Claude Platform OAuth, beta) that goes through looks like any other Claude API response, so the bill is verified in the Claude Console. When testing, sign in as someone who holds the Admin or Billing role in the test customer's organization, since other members can't open the page you need. Within about a minute, your app's spend this month against the cap shows on that organization's Linked platforms page, https://platform.claude.com/keys/linked-platforms.